A SOX program manager with a small team faced a testing calendar full of journal entry approvals and reconciliations. Internal audit, management monitoring and audit committee oversight at his company had all proved effective, and he wanted to know whether that could lighten the workload.

It might. The audit-support skill in Anthropic's finance plugin says effective entity-level controls may reduce the extent of testing needed for process-level controls. Entity-level controls, in the skill's definition, are broad controls at the organizational level that affect multiple processes, and the three he named are among its examples. The word is "may", and the skill also says these controls typically cannot replace process-level ones, so the approvals and reconciliations would typically need to stay in place. He could propose a narrower testing extent for review by qualified financial professionals, since the skill provides no audit or legal advice.